**Fine-tuning an automated PR review step**

A specialized workflow, such as a pull request review with its own system prompt and a `--max-turns` value of 20, calls for finer control than automatic mode detection supplies. The extra flags go one per line in a YAML block beside the prompt:

```yaml
    prompt: "Review this PR"
    claude_args: |
      --max-turns 20
      --system-prompt "You are a code review specialist"
```

These lines sit under `with:` in a step that uses `anthropics/claude-code-action@v1` and also passes `anthropic_api_key`. The input carrying the flags is `claude_args`, which Claude Code Action's Experimental Features page presents as advanced mode control.